Skeleton screens are the recommended loading state for an MCP App in Claude. They are shown while content loads and should match the layout structure of the final content, so that the swap from placeholder to real content is smooth. For inline content, which appears within the conversation itself, spinners should be avoided because skeletons feel more native.